Decide what one row should represent, then trim the Usage and Cost Analytics API cost request to fit. Start from a request grouped by both project and a project tag such as `cost_code`, a beta option for Claude Enterprise organizations. A row per tag value needs `claude_project_id` taken out of the group-by values. A row per project needs `tags.claude_project[cost_code]` taken out instead. For just one row covering the entire date range, send neither of them in `group_by`.